A city planner reviewing research on bike-lane usage suspects that the studies don't all agree, and she needs to decide what to investigate next. The `/summarize` slash command of the research-agent demo in Anthropic's anthropics/claude-agent-sdk-demos repository sets aside two parts of its summary for this.

Part 4, Contradictions and Uncertainties, has Claude report areas where sources disagreed, information that couldn't be verified, and topics needing more research. Part 5, Knowledge Gaps, covers questions that couldn't be answered, areas with limited information, and recommended follow-up research.

The first of these mostly deals with material that was found but conflicts or remains unconfirmed, while the second deals with what the research failed to turn up. Both are written from the research notes in `files/research_notes/`, and the follow-up recommendations give the planner her next questions.